**Q: New here. When the Cookbook's test case generator runs, is Claude just asked to spit out values, or is there some thinking step first?**

There is a planning step first. The Claude Cookbook notebook for generating synthetic test data uses a meta-prompt, a set of instructions wrapped around your prompt template, that tells Claude to work inside `<planning>` tags before writing the test case. The plan has two steps:

1. Summarize the prompt template and the goal of the user who created it.
2. Go through each variable (a placeholder such as `{{QUESTION}}`) and consider what a paradigmatic, realistic value would look like.

The test case comes after the plan. Both versions of the meta-prompt, with and without user-provided examples, ask for these two steps.